Claude Managed Agents has its own steps for moving an agent to a new model, distinct from the migration guidance for Claude Fable 5.2 and Claude Mythos 5.2, which covers Messages API code. Two agent settings need attention in a move to either model. An agent with an advisor carries a second model name, the advisor's `model`, and it must become `claude-fable-5-2` or `claude-mythos-5-2` when the agent's model changes. Also remove `speed: "fast"` from the agent's `model` object if that setting is present.